To see the opt statuses of the phone numbers assigned to an SMS consent in Zoom Phone, a developer sends `GET /phone/sms_consent/{consentId}/phone_numbers/opt_status`, filling in the consent's ID. The Zoom plugin's endpoint inventory for the Zoom Phone API gives this call the operation ID `getNumberConsentOptStatus`. No other operation shares its tag, since it is the only entry under SMS Consent.